**Speaking as the operator after a conversation has begun**

How can an application give Claude a fresh instruction that counts as the operator's, once the conversation already holds preserved thinking? Rewriting the top-level system prompt risks invalidating that thinking, so the prompt is left unchanged. If the Claude model accepts system messages, the application adds one more entry to the conversation and sets its role to `system`. Claude reads this `role: "system"` message as coming from the operator. A coding tool switching to review work on the Claude API might send:

```json
{
  "role": "system",
  "content": "Review mode is on. Comment on the code and suggest fixes."
}
```